**Helper getters on `IZoomVideoSDK`**

`IZoomVideoSDK`, the main interface of the Zoom Video SDK for Linux, hands out feature helpers through fourteen getter methods. A helper is an object that controls one feature, such as audio, chat or cloud recording. Every getter takes no arguments and returns a pointer to its helper. The command channel getter, `getCmdChannel()`, is the one whose name does not end in "Helper".

```cpp
virtual IZoomVideoSDKAudioHelper* getAudioHelper() = 0;
virtual IZoomVideoSDKVideoHelper* getVideoHelper() = 0;
virtual IZoomVideoSDKUserHelper* getUserHelper() = 0;
virtual IZoomVideoSDKShareHelper* getShareHelper() = 0;
virtual IZoomVideoSDKRecordingHelper* getRecordingHelper() = 0;
virtual IZoomVideoSDKLiveStreamHelper* getLiveStreamHelper() = 0;
virtual IZoomVideoSDKChatHelper* getChatHelper() = 0;
virtual IZoomVideoSDKCmdChannel* getCmdChannel() = 0;
virtual IZoomVideoSDKPhoneHelper* getPhoneHelper() = 0;
virtual IZoomVideoSDKLiveTranscriptionHelper* getLiveTranscriptionHelper() = 0;
virtual IZoomVideoSDKCRCHelper* getCRCHelper() = 0;
virtual IZoomVideoSDKWhiteboardHelper* getWhiteboardHelper() = 0;
virtual IZoomVideoSDKSubSessionHelper* getSubSessionHelper() = 0;
virtual IZoomVideoSDKIncomingLiveStreamHelper* getIncomingLiveStreamHelper() = 0;
```